**Q: We run our Claude Code self-hosted runner in Docker Compose with `restart: always`. Each restart gives us a clean container, so we're fine for production, right?**

No, a restart doesn't give you a clean container. The `restart: always` policy does restart the runner after a crash and after the normal exit that follows a drain (the runner's graceful shutdown). However, Docker restarts the same container with its writable layer intact, so the runner comes back on a reused filesystem. Hardening guidance for self-hosted environments, which are in public beta on Team and Enterprise plans, recommends a fresh container or VM that's destroyed when the runner process exits.

Treat the restart-policy setup as an evaluation recipe. For production, either recreate the container for each run or use an orchestrator that recreates it for you.